`r.http_response` was the only route to JSON decoding and the body iterators on a `.with_raw_response` result in the `anthropic` Python SDK 0.x, as in `r.http_response.json()` or `r.http_response.iter_bytes()`. That route still works in 1.x, and existing calls through it need not be rewritten. The 1.x classes `APIResponse` (sync) and `AsyncAPIResponse` (async) add a shorter path by exposing `json()`, `iter_bytes()`, `iter_text()` and `iter_lines()` on the response object itself.

```python
# sync
data = r.json()

# async
data = await r.json()
```

Async iteration takes the form `async for chunk in r.iter_bytes():`.